Enterprise field collaboration is the fourth and last scenario in the Zoom Plugin's React Native reference for the Zoom Video SDK. Operators in this scenario join task sessions on mobile. The app relies on helper modules for audio/video controls and for remote assistance patterns. The Zoom Plugin is a partner-built Claude plugin for planning, building and debugging Zoom integrations.